Whether a user can answer without scrolling is the test for how much to ask at once during setup of the ip-legal plugin. The numeric limit behind it is 2-3 answerable prompts per turn, with every subpart counted separately; bundling 5 subparts under one heading does not make them one question, it makes them 5. Structured questions that the user can tap through are favored wherever they fit, since they avoid typing. These batching rules are part of the `cold-start-interview` skill, the setup interview in Anthropic's claude-for-legal GitHub repository.